An incremental sync of logged time from Jira Cloud needs to know which worklogs (time entries on issues) have changed since some point. The Jira Cloud REST API answers that with a list of IDs of worklogs changed since a timestamp, served by `GET /rest/api/3/worklog/updated`. Reading, editing or deleting a single entry happens elsewhere, at `/rest/api/3/issue/{keyOrId}/worklog/{id}` with the `GET`, `PUT` or `DELETE` method. Both endpoints appear in the jira-api skill's API reference in Anthropic's claude-tag-plugins repository.

```
GET    /rest/api/3/issue/{keyOrId}/worklog/{id}
PUT    /rest/api/3/issue/{keyOrId}/worklog/{id}
DELETE /rest/api/3/issue/{keyOrId}/worklog/{id}
```